Splitting one long operation into several smaller chunks is worth considering when Claude calls your tool from code, and the tool's execution should also have a timeout of its own. Both measures help a result arrive in time on the Claude API. They guard against the `TimeoutError` of programmatic tool calling (code execution tool `code_execution_20260120` or later), which a pending call raises in Claude's running script if no tool result comes within about 4 minutes.